# Reading a Slash Command File: `morning-note` in the Equity-Research Plugin

Anthropic's GitHub repository anthropics/financial-services, titled "Claude for Financial Services," holds reference agents, skills and data connectors for investment banking, equity research, private equity and wealth management. Part of the repository is organized into vertical plugins, which bundle skills, slash commands and data connectors by financial-services vertical. The equity-research plugin includes a slash command named `morning-note`, and its whole definition fits in one short Markdown file, `plugins/vertical-plugins/equity-research/commands/morning-note.md`:

```markdown
---
description: Draft a morning meeting note
argument-hint: ""
---

Load the `morning-note` skill and draft a concise morning note covering overnight developments, earnings reactions, and trade ideas across the coverage universe.
```

Between the two `---` lines sits the front matter, a header of metadata about the command. It has two fields. The `description` field reads "Draft a morning meeting note", and the `argument-hint` field is set to an empty string.

The single sentence below the header is the instruction that Claude receives, and it asks for two things in order. Claude first loads a skill that shares the command's name, `morning-note`. It then drafts the note, which is to be concise and to address three subjects across the coverage universe: overnight developments, earnings reactions and trade ideas.

Although trade ideas are among those subjects, the repository's README sets a limit on how any output should be treated. It states that the agents draft analyst work product, research notes included, "for review by a qualified professional," and that they do not make investment recommendations. A morning note produced by this command is therefore a draft awaiting human sign-off.